Thirty stamp albums arrive for appraisal, and the developer of a collectors' app wants the same AI appraiser to look at each album in a separate workspace. Does that take thirty agent definitions, and can all thirty workspaces be open together?

One definition is enough in Claude Managed Agents (beta). The primary thread's agent can call multiple copies of a single subagent, producing several session threads tied to one `agent`. A session, however, can have at most 25 child threads at a time. Finishing does not free a place, because idle threads count until they are archived. The primary thread, advisor consultation threads and a workflow run's threads don't count.

The app can archive finished appraisals to make room for the last five albums. In Python:

```python
archived = client.beta.sessions.threads.archive(thread.id, session_id=session.id)
```

Archiving succeeds only on an `idle` thread.